**I assume capitalization doesn't matter for Zoom Meeting SDK Web event names, so `'OnUserJoin'` should work as well as `'onUserJoin'`. Right?**

No, capitalization matters. Event names passed to `ZoomMtg.inMeetingServiceListener` are case-sensitive, according to the Meeting SDK Web troubleshooting guide in the partner-built Zoom plugin (anthropics/knowledge-work-plugins). The correct spelling is `'onUserJoin'`, with a lowercase first letter. Both `'OnUserJoin'` and the hyphenated `'on-user-join'` are wrong. The guide lists a wrong event name as one of the reasons these listeners never trigger, so compare the string character by character when a callback stays silent.

```javascript
'onUserJoin'   // Correct
'OnUserJoin'   // Wrong
'on-user-join' // Wrong
```